In a code review for a desktop audio editor, one function stands out. After opening the browser so the user can log in with a Claude account, the editor asks the company's server every few seconds whether login has finished, then accepts whatever session the server reports.

The reviewer should reject this pattern. For Sign in with Claude, which is in beta, a desktop, mobile, or CLI app that waits for the sign-in's result must not get that result from the developer's back end. Polling, as the editor does, is one example of the forbidden approach.

The risk is account takeover: someone else could sign in as the user. The audio editor's login needs redesigning so that the waiting app doesn't obtain the result from the back end.